# Find-and-replace gone wrong: removing `type` from a PHP Managed Agents client

**Background.** A team upgraded the Claude API PHP SDK to the version for API version `2026-10-21`. That version removes the enums that had a single case, such as `Anthropic\Beta\Sessions\Events\ManagedAgentsTextBlock\Type::TEXT`, from required fields. Nearly all are on Managed Agents classes under `Anthropic\Beta`.

**First failure.** This line threw "Unknown named parameter", because `with()` no longer takes `type`:

```php
ManagedAgentsTextBlock::with(text: 'Hello Claude!', type: Type::TEXT);
```

The correct form is shorter:

```php
ManagedAgentsTextBlock::with(text: 'Hello Claude!');
```

**The overcorrection.** An engineer then stripped `type` from the whole codebase, including requests written as plain arrays. That was a mistake. Array requests are untouched by the upgrade and still need their `'type'` key. The team restored those keys. A sibling Ruby service on Ruby SDK v2 follows the same rule for hashes, where both the event and its content block carry a `type`:

```ruby
client.beta.sessions.events.send_(
  session.id,
  events: [{type: "user.message", content: [{type: "text", text: "Hello Claude!"}]}]
)
```

**What the audit checked next.**

- Positional `with()` calls. With `type` gone from the signature, every argument after it moves up one position, so each call was read by hand.
- `$client->beta->sessions->resources->add()`. Its `type` argument accepts only the string and defaults to `'file'`, so the team dropped it. In the Ruby service, the `type:` keyword of `client.beta.sessions.resources.add` has a default too.
- `withType()` on the affected classes. It accepts only the string now, not an enum case.